A product launch that includes an AI component gets routed to use case triage and to an AI impact assessment in Anthropic's claude-for-legal repository. The two destinations are `/ai-governance-legal:use-case-triage` and `/ai-governance-legal:aia-generation`, both commands of the AI Governance plugin. Spotting the AI component and making that handoff is the job of the product counsel plugin, which works together with the AI governance and privacy plugins in what is called the plugin triangle.